Fatima keeps the inventory of outside software for an engineering consultancy. For each new item she records who looks after it, what license applies and whether it includes code from other projects. A colleague has just asked to add a set of AI agent add-ons.

For the GitHub repository anthropics/claude-tag-plugins, which holds plugins for @claude (Claude Tag), her entry is short. Its maintenance status is active, and Anthropic maintains it. Bug reports and PRs (pull requests) are welcome, with details in CONTRIBUTING.md. The license is Apache License 2.0, given in the LICENSE file.

One plugin needs an extra line. The `claude-tag-data-viz` plugin bundles four third-party JavaScript libraries, React, ReactDOM, react-is and Recharts, under their original MIT licenses. Fatima can find the full attribution and license text in the repository's NOTICE file.